**Which Anthropic SDK calls quietly give you just part of an Admin API list? I'm reviewing code in PHP, Ruby and Rust.**

Look for one call in each language. On lists from the Admin API (Anthropic's organization-management API), these three return a single page of results: `->getItems()` in PHP, `.data` in Ruby and `.await` in Rust. Code that relies on them sees only that page, even when more exist.

| SDK | One page | Every page |
| --- | --- | --- |
| PHP | `->getItems()` | `->pagingEachItem()` (0.55.0+) |
| Ruby | `.data` | `.auto_paging_each` |
| Rust | `.await` | `.auto_pager()` |

Wherever the code must process all members, workspaces or keys, swap in the right-hand call. For PHP, also check the installed SDK version, since `->pagingEachItem()` requires 0.55.0 or later.